Priya administers laptops for a research lab whose staff reach their model provider through an AWS profile. She told Claude Desktop to reuse each user's model credential for the lab's own telemetry collector, yet the exports arrive with no credential header at all.

This is expected behavior in Claude Desktop on 3P (third-party deployments). With `otlpAuthMode` set to `inference-credential`, the app sends a user's bearer-token inference credential, but some credentials are never sent, such as an AWS profile, a Google credentials file or a Claude Console sign-in. In those cases telemetry still exports, only without the header. Where a credential is sent, the collector must accept it as issued.

Priya's fix is `otlpHeadersHelper`, the full path to a script that prints collector headers as JSON, for example `{"Authorization": "Bearer …"}`. Both keys have existed since version 1.30096.1.